`uv run main.py` starts the main application in the Claude Academy course "Introduction to Model Context Protocol" and tests the complete flow between the MCP client, the Model Context Protocol (MCP) server and Claude. It is run once the client functions are implemented.

```
uv run main.py
```

A suggested question is "What is the contents of the report.pdf document?". In the flow that the course lays out, Claude is sent the server's tools with that question and chooses the `read_doc_contents` tool, which the application executes through the client.